**Q: Which is riskier in the ad-manager skill's view: changing who sees my ads or changing how much I spend?**

Changing who sees them. The Change Playbook of the ad-manager skill, part of Anthropic's small-business plugin, rates targeting changes as higher risk than budget changes for two reasons: their effect is not obvious, and in practice they are not instantly reversible, because the audience data resets. The difference shows in the Reversible line of the playbook's sample approval blocks, the summaries an owner approves before a change. The budget increase example reads:

```
Reversible:  Yes, immediately
```

The example that narrows a campaign's geography from 50 miles to 25 miles reads:

```
Reversible:  Yes, but the audience learning restarts
```